An owner who gets Canva designs one after another sits through N round trips where one would do; with 8 designs generated, waited on and shown in turn, the example given is a slow drip lasting 10 minutes. The alternative is to launch the whole batch together, poll the jobs concurrently, wait for all to finish, export each one, check it visually, and present afterward. Anthropic's small-business plugin sets this parallel order for Claude in its social-content-engine skill.